**Q: New to this. The Claude Enterprise tunnel setup mentions certificates. Do I have to go get one somewhere, or can it be generated for me?**

It can be generated. The MCP tunnel stack includes a proxy, `mcp-proxy`, which needs a server certificate issued by a certificate authority (CA) that your tunnel trusts. The stack's setup component is able to produce both pieces, the CA and the server certificate, and then add that CA to the tunnel. To do so it uses a setup token, which an Owner creates in claude.ai, and it goes through the tunnel certificate API. That API is in beta. With this route, the CA key is kept in the deployment. Bringing your own CA or your own server certificate is also possible, so tell the Owner whether you'll need a setup token.